The agent map is a feature of the Claude Code extension for VS Code, added in version 2.1.269 on September 11, 2026. It opened from a footer pill labeled "N agents" and laid out the session's sub-agents, with a card for each agent, a Stop agent control, and transcripts that are read-only. Focus view gained a related addition in the same release: live progress rows for running subagents, placed under the tool-call groups.